# Python and Node.js token generators for the Zoom Video SDK, compared

The Linux Session Join Pattern guide, part of the partner-built Zoom plugin in Anthropic's knowledge-work-plugins repository, shows how to generate a Zoom Video SDK JWT (the signed token used to join a session) in two languages.

**What they share.** Both functions build a payload from `app_key` (the SDK key), `iat` (issued-at time), `exp` (expiry time), `tpc` (the session name) and `role_type`, and both sign it with the SDK secret. Their timing is also identical: `iat` is the current Unix time in seconds minus 30, and `exp` is `iat + 60 * 60 * 2`, which makes the token last 2 hours.

**Where they differ.**

| | Python | Node.js |
|---|---|---|
| Import | `import jwt` | `require('jsonwebtoken')` |
| Function | `generate_video_sdk_jwt` | `generateVideoSDKJWT` |
| Issued-at time | `int(time.time()) - 30` | `Math.floor(Date.now() / 1000) - 30` |
| Signing call | `jwt.encode(payload, sdk_secret, algorithm="HS256")` | `jwt.sign(payload, sdkSecret)` |
| Optional claims | `session_key`, `user_identity` | none |

The Python signature is `generate_video_sdk_jwt(sdk_key, sdk_secret, session_name, role_type=1, session_key="", user_identity="")`. Its two extra arguments default to empty strings and reach the payload only when they hold a value:

```python
if session_key:
    payload["session_key"] = session_key
if user_identity:
    payload["user_identity"] = user_identity
```

The Node.js signature is shorter, `generateVideoSDKJWT(sdkKey, sdkSecret, sessionName, roleType = 1)`, and offers no argument for a session key or a user identity, so its payload always holds exactly the five shared claims. The Python call names the HS256 algorithm explicitly, whereas the Node.js call passes only the payload and the secret.